**Q: I'm looking over the Sonos plugin for Claude before adding it. What exactly are the playback tools it exposes?**

The Sonos listing in the Claude marketplace names ten playback tools, nine beginning with `play_` plus `pause`:

- `play_album`
- `play_artist`
- `play_track`
- `play_playlist`
- `play_radio`
- `play_station`
- `play_sonos_favorite`
- `play_sonos_playlist`
- `play_player_line_in`
- `pause`

Note that `play_playlist` and `play_sonos_playlist` are separate tools, and so are `play_radio` and `play_station`. The listing describes the playback capability as playing music and radio from your connected music services, or your Sonos favorites and Sonos playlists.